**Q: Our gateway wraps every provider error in our own JSON envelope, but we keep the HTTP status code. That should be enough for Claude Code, right?**

No, the status code alone isn't enough. Claude Code has automatic retry logic that resends a request after the upstream provider rejects a capability, and most of that logic matches on the wording of the upstream's error. When your LLM gateway replaces that wording with its own envelope, the recovery path breaks even though the status code is preserved.

Forward error response bodies unmodified. The exception is an envelope whose message carries a stable `capability_rejected:` token, a marker that identifies the rejection, such as `capability_rejected: thinking_signature` for a rejected thinking signature. With that token in the message, Claude Code can still recognize the error.